`pushMessages()` on a PHP tool runner (beta, Claude SDK) has a side effect beyond adding messages: it flags the runner's state as mutated. Once that flag is set, the automatic append is skipped for that turn, so the caller supplies both halves of the exchange in order.

```php
$runner->pushMessages(
    ['role' => 'assistant', 'content' => $message->content],
    ['role' => 'user', 'content' => $toolResults],
);
```

The first argument is the assistant turn, taken from the `$message` that the runner yielded. The second is a user message whose content, `$toolResults`, is the array of `tool_result` entries the application built.